An internal tools developer at a publishing house has been asked to collect what Claude read and said during several Slack tasks, so the team can study which requests worked well. So far he has been copying threads by hand into a document, and he has found no settings page that displays the messages.

For Claude Tag, which is Claude working in Slack channels, the route is the Compliance API. Anthropic keeps a transcript of each session, meaning each working conversation Claude runs, and an organization can read those transcripts through that API. He should check two conditions first: the organization must be on the Enterprise plan, and the Compliance API must be enabled. Both must hold. Claude Tag admin settings are no substitute, because no page there or in Slack shows admins the individual messages people send Claude.